In a smart-contract review service, the model doing the work can consult a second model on hard calls. The engineer upgraded the working model to Claude Mythos 5.2, left the consulting model on Claude Fable 5.1, and now gets a 400 error.

The setup uses the advisor tool, which is in beta. The working model is the executor and the consulted one is the advisor. A Claude Mythos 5.2 executor accepts only Claude Mythos 5.2 or Claude Fable 5.2 as its advisor, and a Claude Mythos 5.1 or Claude Fable 5.1 advisor returns a 400 error.

The fix is to set the advisor's `model` to `claude-mythos-5-2` or `claude-fable-5-2`. Claude Mythos 5.2 is available only to organizations verified through Anthropic's verification programs, such as the Cyber Verification Program.